**Questions and answers: slash commands in the example MCP client**

These answers concern the example Model Context Protocol (MCP) client in the Claude Academy course "Claude with Amazon Bedrock".

**Where do the commands that appear after a forward slash come from?**
They are the prompts available from the MCP server, shown as commands. Typing a forward slash in the running client lists them. "/format" is one example, and it rewrites a document's contents in Markdown format.

**What is an MCP prompt made of?**
Messages. A prompt defines a set of user and assistant messages for the client to use.

**Why does the client ask for a document after "/format" is selected?**
The "format" prompt expects a `doc_id` parameter. The client therefore asks the user to choose from the available documents, and the ID of the chosen document is interpolated into the prompt text.

**In what role does the "format" prompt reach Claude?**
The example client sends it as a user message. MCP prompts in general can include both user and assistant messages, and this particular prompt is fed directly to Claude as a user message once the ID has been filled in.

**How does the document's content reach Claude?**
Through tools. The message gives Claude the instructions and the document ID. In the example client's flow, Claude then uses the available tools to fetch the content of that document.

**What does the user get back?**
Claude responds with the reformatted result, which for "/format" is the document rewritten in Markdown.